Stops and script-ending errors have different effects in a Claude Managed Agents session with async tools (beta). After most stops, the agent's scripts stay open and continue with no time limit, and the thread stays `running` while they work. Some errors aren't stops. At those errors, the server ends the thread's scripts and closes their calls, which it does by writing a result with `is_error` set to `true`. A `session.error` event that ends the turn because of a safety check by Anthropic is one example.